Will a half-finished rule break the ticket lookups that Claude performs for support agents? A developer at a ski resort operator has drafted checks for the actions Claude takes, and she plans to hard-code every answer to "allow" during the trial to be safe.

Shadow mode in Inference hooks, a Claude Enterprise feature, makes that unnecessary. In shadow mode no tool call is blocked, whatever the AI security server answers. The server still sees them: with **Validate tool calls** on, it receives tool call frames, which carry the tool calls in Claude's responses, and it can return its real verdicts for her to review.

She sets **Mode** to **Shadow mode**, turns on **Enforce verdicts**, and leaves **Validate tool calls** on. That switch is on by default in a new configuration and works only while **Check prompts and tool calls** is on.